**A warning above the message box, and a half-written note**

Halfway through typing a long question to Claude about a client's invoices, a bookkeeper named Ruth clicks a button in an expense tool displayed in the conversation. She worries that her typing will be wiped out. On another day, the same button fills the box with text, and a warning appears over it.

The expense tool is an MCP App, and its view (one rendered instance of its UI in Claude) sends messages with `app.sendMessage`. Claude doesn't replace a draft that the user already has in the message box unless the user agrees, so Ruth's question stays until she decides otherwise. When Claude does fill the message box with a view's text, a caution can appear above the box. It opens with "Use caution before running this prompt." Ruth can read the text before she chooses to send it.